**What's the tell that an MCP tunnel in claude.ai is a research preview one, and why would it matter for diagnostics?**

Open the tunnel's page in claude.ai. It's a research preview tunnel if the page shows a **Beta** badge or **Beta token**, or if it has no **Connect tokens** section. Any one of those signs is enough.

It matters because the Claude Enterprise tunnel checks, such as the connection check, the tool call test, and failure tracing, apply to a research preview tunnel only on release 3.0.0 or later. If your install runs an earlier release, you have two options: follow the procedure for upgrading from research preview, or contact your Anthropic account team.